Code Review is the pull-request layer among the security tools for Claude Code, and it is available on Team and Enterprise plans. It runs a multi-agent review of a pull request that covers both correctness and security, with the full codebase as context. Code Review is distinct from the Claude Security plugin, which performs deep vulnerability scans on demand or through its own GitHub Actions job.